**We pay per seat for Claude Enterprise. I expected the analytics cost endpoint to represent everything on our plan. Does it?**

No. On a seat-based Claude Enterprise plan, the Usage and Cost Analytics API reflects usage credits only. That limit holds for both endpoints: the token counts from `GET /v1/organizations/analytics/usage` and the amounts from `GET /v1/organizations/analytics/cost`. Switching from one endpoint to the other won't widen the view.

When you present these numbers, label them as covering usage credits. Claude Enterprise organizations have a further limit as well: their reports can't be split by API key, workspace or service tier.